A writing-coach product has a live Claude-account login. Its developer renamed the app in the Claude Console ten days ago, and the change is still under review. He considers uploading a fresh logo to buy more time, and moving the homepage to `claude-coach.example.com`.

Neither helps under Sign in with Claude, which is in beta. If Anthropic hasn't approved a change to a live app after 14 days, only test users (the people on the app's **Test users** list) can sign in, and a further change doesn't restart those 14 days. The same limit applies if Anthropic declines the change. The proposed homepage would also shut out regular users: a hostname that contains or imitates `claude` or `anthropic` restricts sign-in to test users, and any change of hostname does so until Anthropic approves it.